When Swift code reaches Claude through Apple's Foundation Models framework, the features on offer are those that Apple's provider protocol can describe. A developer whose Messages API integration depends on beta headers should know that they fall outside this set. They are named among the unavailable features of Claude for Foundation Models, the beta package for this integration, on the same list as batch processing and stop sequences.